An engineer at a construction firm is drafting a runbook script for tablets stolen from job sites. The draft's first and only step ends the worker's Claude sessions, which leaves a way back in.

In Claude Enterprise, the Admin API request `POST /v1/organizations/users/{user_id}/sign_out` (in beta) signs a member out everywhere without removing them. It should come second. Begin at the identity provider, the company's login system: sign the person out there or disable their account. If that is skipped, whoever has the tablet can sign in to Claude again through the identity provider session on that device or through the person's mailbox.

So the script's order is identity provider first, then the member lookup by email, then the `sign_out` request with the member's `id`. The Claude steps use a key with the `read:members` and `write:members` scopes.